A freelance photographer tries to join a client-gallery service through its Claude connector and is stopped by Claude's approval page, which reads "Can't sign in to" followed by the app's name. In the Signing in with Claude beta, people outside the developer's Claude Console organization see this when the OAuth app's **Who can link** setting is limited to that organization.

The fix is to open the app to other people, and the result depends on approval. If Anthropic has approved the app, anyone can sign in after a few minutes. If it hasn't, only test users can sign in until approval comes. Opening an unapproved app also costs existing access: organization members who aren't test users lose sign-in. The developer can keep up to 10 of them by adding them as test users in the same save.